**A Claude API citation on my PDF shows `end_page_number` 4, but the quoted sentence is entirely on page 3. Bug?**

That's the expected value. When the cited document is a PDF, the citation locates its quote with page numbers in `start_page_number` and `end_page_number`. Pages are counted from 1, and `end_page_number` is one past the end, so a quote that sits only on page 3 reports an `end_page_number` of 4. To display the last page the quote is on, subtract 1.

Plain-text citations follow the same one-past-the-end rule for `end_char_index`, but note the different starting point: character positions count from 0, while PDF pages count from 1.